Every time Aisha, a grant writer for a community garden, asks Claude Cowork for help, she pastes in the same paragraph about her organization and her preferences. She keeps it in a note on her desktop and is tired of copying it.

What she needs is standing context, meaning background that stays in place instead of being retyped for each request. The Claude Academy course "Introduction to Claude Cowork" presents two ways of giving Claude Cowork standing context: global instructions and projects. Both are the subject of the lesson "Standing context: Global instructions and projects", which belongs to the course part "Make Claude Cowork yours" and follows the lesson "Get better results faster". Aisha can open the course at academy.claude.com, go to that lesson, and learn about global instructions and projects in place of her copy-and-paste habit.